A marina operator wants an agent to sort incoming berth requests overnight through the harbor software's OAuth-protected MCP server. Its developer keeps a shared login in a config file, dislikes rotating it, and worries that dropping it will force a switch away from `claude-sonnet-5-5`.

Workload authorization grants (WAG) in Claude Managed Agents remove the stored secret. The agent reaches the MCP server under its own identity, with no token for the developer to create or rotate. The model can stay, because WAG is offered on all models through the Claude API.

The feature is in beta and available by request, so the organization asks for access first, and the MCP server must support WAG. Requests carry the Managed Agents beta header:

```bash
-H "anthropic-version: 2026-10-21" \
-H "anthropic-beta: managed-agents-2026-04-01"
```